A credential that shows up during a Claude Code session also ends up on disk, readable as plain text. This happens if a command prints the credential or if one of Claude's tools opens a `.env` file. Nothing encrypts transcripts or history at rest, so only OS file permissions stand between that value and anyone reading the disk. The place to look for it is the session transcript, which lives under your home directory at `~/.claude/projects/<project>/<session>.jsonl`.